**Enable for your organization (Cowork)**

**Enable for your organization** is the switch that turns Cowork on or off for a Claude Team or Enterprise organization where **Chat** and **Cowork** are separate options. To use it, sign in to Claude as an Owner or Primary Owner, open **Organization settings > Cowork**, and find it under **Cowork**. The switch covers the whole organization. Enterprise plans can also use groups and custom roles to enable Cowork for specific teams.